Follow-up scans in Claude Security (beta, Enterprise plans) come after a project's first, baseline scan, and they don't run on a fixed schedule. Claude checks the project's repositories for new commits and scans the changes regularly, with timing based on how risky and complex the changes are. How long each follow-up scan takes also varies, depending on the repository and on the actions the scanning agent takes.